**Q: Any way to make Claude answer quicker in Slack?**

Claude Tag has fast mode, which produces faster output at a higher cost per token. You control it with a command, meaning an @-mention followed by an exact word that starts with `!`:

```text
@Claude !fast
@Claude !fast off
```

`@Claude !fast` turns fast mode on, and `@Claude !fast on` does exactly the same thing. `@Claude !fast off` puts you back at standard speed.

Only `on` or `off` can follow the command. Any other text after `!fast`, such as `@Claude !fast summarize this thread`, makes the message an ordinary prompt instead of a command. Send the command first and your request separately. Fast mode runs on Opus models, so the command can also change the session's model.